A recipe app has an agent that builds shopping lists by calling the app's pantry function. The developer's draft posts the cook's request first and starts listening afterward, and she wants to know whether that order is right.

The basic streaming loop for Claude Managed Agents (beta) goes the other way. The client opens the session's event stream, then sends the `user.message` while the stream is live. It reads events with `for await` and switches on `event.type`, where `agent.custom_tool_use` marks a call to a custom tool, one the client executes. In TypeScript:

```typescript
const stream = await client.beta.sessions.events.stream(session.id);
await client.beta.sessions.events.send(session.id, {
  events: [{ type: "user.message", content: [{ type: "text", text: "Plan a list for three dinners." }] }],
});

loop: for await (const event of stream) {
  switch (event.type) {
    case "agent.custom_tool_use":
      // handle by event.evaluated_permission
      break;
    case "session.status_idle":
      if (event.stop_reason.type !== "requires_action") break loop;
      break;
  }
}
```

The stream comes from `client.beta.sessions.events.stream(session.id)`.